**Benchmarking prompt caching on the Claude API. How do I get a cold-cache measurement when my prompt has already been cached?**

Begin the system prompt with a tag that has never been sent. Prompt caching reuses a prefix the API has already processed, so a new string at the very start produces a prefix the cache has not seen. Anthropic's latency optimization cookbook does this in Python by placing the tag in parentheses ahead of everything else:

```python
def ledger_system(tag, ledger_rows=None):
    paid = "\n".join(LEDGER_ROWS[:ledger_rows])
    return f"({tag})\n\n{MEMO_SYSTEM}\n\n=== PAID CLAIMS ===\n{paid}"
```

`MEMO_SYSTEM` is the cookbook's claims-adjuster prompt with its underwriting manual, and `LEDGER_ROWS` holds lines of a mock paid-claims ledger. Substitute your own content, keep the tag first, and pick an unused tag for each cold test.